**Q: I'm the estimator, and I'll be typing our labor rate into Claude for Manufacturing onboarding. In how many places will that number show up afterwards?**

A: Within onboarding's replies, it is shown once. The `onboarding` skill allows a commercial rate you typed to appear only in the internal rates section of the approval draft, headed "Commercial rates — internal, check these before you say yes", so a typo can be caught. It must not appear in the sentence asking for the yes, the confirmation after the write, the setup summary, the config profile page or the gaps list. Before sending, Claude is to check the reply for any typed rate number outside that internal section and rewrite if it finds one. A rate already set in the environment is not repeated at all.